**HubSpot Skills - Automations.app: scope and CRM data skills**

HubSpot Skills - Automations.app is a plugin in the Claude marketplace. It supplies Agent Skills for work in HubSpot, and each skill has its own identifier and its own task. According to its marketplace listing, the plugin covers nine areas: HubSpot CRM, lifecycle stages, audience segmentation, marketing email, campaigns, workflows, sales pipelines, Service Hub tickets, and revenue reporting. CRM stands for customer relationship management.

Two of the included skills deal with the CRM data itself, and they approach it from different sides.

The first is `hubspot-crm-api-readiness`, a planning skill. It prepares data pulls from the HubSpot CRM API, and the pulls that it plans are read-only. Its planning takes in four subjects: object associations (the links between CRM records), property selection (the choice of which fields to retrieve), pagination (results returned one page at a time), and limits.

The second is `hubspot-crm-data-quality`, an auditing skill. It examines HubSpot contacts and companies, along with deal associations. Duplicate records, owners, and missing CRM fields also fall within its audit.

Associations appear in both descriptions, but with a different purpose in each. For `hubspot-crm-api-readiness`, object associations are part of planning how data will be pulled. For `hubspot-crm-data-quality`, deal associations are one of the things under audit. The first skill concerns how to get records out of HubSpot, while the second concerns the condition of the records.